**Claude Science desktop app on macOS: two update modes**

The Claude Science desktop app on macOS updates in one of two ways. When it opens in a browser tab, it checks in the background and shows **Update available**, and **Restart to update** installs the update. When it opens in its own window, it downloads updates by itself and installs them on quit, and **Claude Science > Check for App Updates…** in the menu bar checks right away. Installing an update from inside the app can switch it from a tab to its own window. The app has closed: access ended December 16, 2026 (January 8, 2027 for Enterprise).